The `cat > file <<EOF` commands a colleague shared are for Bash, and the developer at a school-bus routing company works in Windows PowerShell. He needs the same two files for an MCP tunnel, the Claude Platform research preview that gives Claude a path to a private MCP server.

The quickstart's PowerShell version pipes here-strings, which are multi-line text literals, into `Set-Content -NoNewline -Encoding ascii -Path <file>`. For the proxy config it uses the double-quoted `@"..."@` form, containing `$env:TUNNEL_DOMAIN`:

```powershell
@"
listen_addr: ":8080"
tunnel_domain: $env:TUNNEL_DOMAIN
tls:
  cert_file: /data/tls.crt
  key_file: /data/tls.key
routes:
  echo: http://hello-mcp:9000
"@ | Set-Content -NoNewline -Encoding ascii -Path config/mcp-proxy.yaml
```

He sets `$env:TUNNEL_DOMAIN` beforehand to the Domain shown for the tunnel in the Claude Console. The Compose file uses the single-quoted `@'...'@` form instead, opening with `@'` and closing like this:

```powershell
'@ | Set-Content -NoNewline -Encoding ascii -Path docker-compose.yaml
```